An SRE named Oskar has two stuck runs on his dashboard. One failed while trying to reach the error tracker, and the other sits waiting for someone to confirm an action.

Both symptoms are covered by the Sentry autofix quickstart in anthropics/claude-quickstarts. The error `mcp_egress_blocked_error` means this setting is missing from `environment.yaml`:

```yaml
allow_mcp_servers: true
```

Oskar restores the line and re-runs `./agents/setup.sh`.

The second run has a different cause. A Managed Agents session that never calls a Sentry tool, or that parks waiting for a confirmation, points to tools that were disabled or set to `always_ask` in the Console after an agent update. The fix is made in the Console, by setting the five tools back to enabled and always allow.